**My MCP servers are missing when I start Claude Code with `--bare`, and it isn't linking to my editor either. What do I need to pass?**

Bare mode connects an MCP server only when you supply it on the command line. A server defined in the project's `.mcp.json` is left alone, so provide the ones you want with a flag such as `--mcp-config <file-or-json>`.

The editor link is a separate limit. In an interactive bare session, Claude Code doesn't make its automatic IDE connection unless you add `--ide`.

If you remember different behavior, the version may explain it. Before v2.1.286, an interactive `--bare` session connected the MCP servers that a normal session would have connected.